The `files[]` parameter of Create Skill Version, a beta Claude API method called with `POST /v1/skills/{skill_id}/versions`, comes with two layout rules. First, every uploaded file must be in the same top-level directory. Second, the upload must include a SKILL.md file at the root of that directory. Both rules apply to the full set of skill files sent in the form-data body.